# How to start a Claude Code session on your computer from your phone

Remote Control lets the Claude app or claude.ai/code drive Claude Code running on your own machine. It works on Pro, Max, Ultra, Team and Enterprise plans, not with API keys. On Team and Enterprise, an Owner must enable it in Claude Code admin settings first.

**1. Install the app if needed.** Inside Claude Code, run `/mobile`. The QR code it shows points to claude.ai/mobile, which opens the app store that matches your phone.

**2. Make a folder available.** Choose one route:

- *Terminal:* run this in the folder and leave it running.

  ```bash
  claude remote-control
  ```

- *Claude Desktop app:* set the Remote Control dropdown to **Continue and start new sessions** or **Only start new sessions**, then leave the app open. When the dropdown doesn't appear, take the terminal route. A folder missing from the **Folders** list in Desktop's settings has to be added. Add only folders you trust, since Desktop marks each added folder as trusted.

**3. Keep the computer awake.**

**4. Pick the folder and send your first message.**

- *Claude app:* open the **Code** tab, tap the computer under **Devices**, and choose the folder.
- *claude.ai/code:* open the environment selector. Choose your computer or folder under **Remote Control**, or your computer under **Other machines**. After selecting a computer, click the folder beside the selector to switch to another one.

**5. Recognize the session later.** Claude Code titles remote sessions by priority: first a name given to `--name`, `--remote-control` or `/remote-control`, next a `/rename` title, next the last meaningful message in existing history, and finally a generated name such as `myhost-graceful-unicorn`. The generated prefix is the hostname unless `--remote-control-session-name-prefix` sets another.